**`CLAUDE_CODE_DISABLE_GIT_INSTRUCTIONS`**

`CLAUDE_CODE_DISABLE_GIT_INSTRUCTIONS` is the per-session override for Claude Code's `includeGitInstructions` setting. For one session, it takes precedence over whatever value that key holds in your settings files. The key it overrides is a Boolean, `true` by default, that determines whether Claude receives the built-in instructions for writing commits and pull requests and the git status snapshot read when a conversation starts.